Claude Sonnet 5.5 can be reached through seven platforms:

- Claude API
- Amazon Bedrock
- Amazon Bedrock (bedrock-runtime)
- Claude Models on Google Cloud (Google managed)
- Claude Models on Google Cloud (Anthropic managed)
- Microsoft Foundry
- Claude Platform on AWS

Its lifecycle status is Active (legacy), meaning that the model is still available although Claude Sonnet 5.6 is now the current Sonnet model.